`AnthropicBedrockMantleClient` and `AnthropicBedrockClient` are the two Amazon Bedrock clients of the Anthropic C# SDK, both in the `Anthropic.Bedrock` package. `AnthropicBedrockMantleClient` belongs to the `bedrock-mantle` endpoint and takes a `MantleAwsClientOptions` config object, which is optional. `AnthropicBedrockClient` belongs to the `bedrock-runtime` endpoint and its `InvokeModel` API. It accepts either `AnthropicBedrockCredentialsHelper.FromEnv()` or credentials that you supply explicitly.